A podcast tool turns transcripts into show notes. Its developer wants the staging site to pick up each prompt tweak automatically, while production keeps one tested setup until someone decides to move it.

Claude Managed Agents covers both when a session (a stateful interaction with a stored, versioned agent) is created, because the agent `version` is optional. Omitting it, or passing the ID as a string, uses the latest version at session-creation time. Passing an object with `version` pins that version for reproducibility. With the Python SDK's beta namespace:

```python
# Staging: latest version at creation time
session = client.beta.sessions.create(
    agent="agent_abc123",
    environment_id=environment_id,
)

# Production: pinned
session = client.beta.sessions.create(
    agent={"type": "agent", "id": "agent_abc123", "version": 3},
    environment_id=environment_id,
)
```

Here `environment_id` names the environment, the template for the container where tools run.